The monthly bill for a job board's résumé-tagging feature has grown past what the finance lead approved, and recruiters also say the tags take a while to show up. The backend developer responds by trimming words from the prompt he sends to Claude, deleting an adjective here and an example there, and measuring again after each cut.

Both complaints concern cost and latency, meaning what the requests cost and how long responses take. Anthropic's prompt engineering guidance for Claude names these two as things that can sometimes be improved more easily by choosing a different model than by reworking the prompt.

The word "sometimes" matters, since a model change is an option to try and carries no guarantee. The developer can run his existing tests with a different Claude model, compare speed, cost and tag quality against his success criteria, and decide from those results.